**`workflow_run.error` (Claude Managed Agents, beta)**

`workflow_run.error` is emitted in two situations in Claude Managed Agents: a workflow run (background work started by the session's agent) met an error, or an error kept a run from being created. Its `error` field gives the reason. `workflow_run_id` identifies the affected run and is `null` when no run was created. For a run that ends with a `result.type` of `error`, this event comes before `workflow_run.status_ended` and holds the same `error`.